Some teams want Claude to automate more on GitHub than pull request review. Code Review for Claude Code examines changes for logic errors, security vulnerabilities, broken edge cases and regressions, then comments on the pull request. When the need is custom automation that goes past this, the route is to run Claude in the team's own GitHub Actions workflows.